An engineer at a contact-center platform needs to find out which clients qualify for Anthropic's added safeguards. She assumes she must upload an export of client accounts somewhere and goes hunting for the endpoint.

No upload is involved. The eligibility check for Enterprise Frontier Safeguards (EFS) on Claude Platform runs on her company's own systems, where each client is matched against Anthropic's eligibility list. The check sends Anthropic neither the customer list nor any customer's name.

She has two ways to do the match. One is to run the matching script that the Anthropic account team provides. The other is to take the rules from the script's instructions and apply them with her own tools, which suits her if the client data already flows through an internal pipeline she'd prefer to extend.